A sports-analytics vendor's sales team promises a football club a two-week test of holding its own encryption key, "fully reversible" if the club changes its mind. The engineer who would set it up has to correct the promise.

On Claude Platform, attaching a customer's key to a workspace linked through Enterprise Frontier Safeguards (EFS) is permanent. Anthropic's record of the key can't be deleted. Archiving the workspace does not change that, and neither does deleting the club's user profile afterwards.

Because a customer-held key is optional with EFS, the club should decide before the attach happens. The attach comes with creating the linked workspace, by selecting the key in the Claude Console or setting `external_key_id` through the Admin API. The Admin API steps for registering the key stop short of attaching it.